**Which pictures Claude accepts, and how to deliver them**

A JPEG, PNG, GIF, or WebP picture can go to Claude together with a written question. In the Messages API, those formats are the media types `image/jpeg`, `image/png`, `image/gif`, and `image/webp`. You can embed the encoded data in the request with the `base64` source type, or point to a web address with the `url` source type. Reading text and images together in this way, as Claude Opus 5.6 does, is called vision.